**An AES key under 256 bits, and other reasons a vault key is rejected**

An AES key with fewer than 256 bits fails the check for a customer-managed encryption key (CMEK), as does a key of an unsupported type. The remedy for both is a new key of a supported type, added in place of the old one. A fresh role assignment may simply need a few minutes before a retry. The check also fails if the key's current version lacks the correct organization tag or the vault's network rules keep Anthropic out. These causes apply to keys in Azure Key Vault.